**Attached our key to a live workspace an hour ago. Is it active, and can I roll back?**

*This EFS workspace was already handling requests when I saved.*

It may not be active yet. On a workspace that already serves traffic, a customer-managed key can take up to a day to take effect after you save.

Rolling back isn't possible. With Enterprise Frontier Safeguards (EFS, in beta on Claude Platform), selecting a key under **Encryption key** encrypts your data with your own key, and the attachment is permanent. A key also turns off some features. For future workspaces, review the limitations of customer-managed keys before saving. The key is optional, and a workspace without one uses an Anthropic-managed key.